After three days at a trade show, Priyanka, a sales engineer, returns to a task list that no longer matches reality. Meetings moved, new requests arrived by email, and several chat threads changed her priorities. Her usual fix is an hour of copying items across by hand.

Priyanka uses the Productivity plugin for Claude, which manages tasks, plans the day and syncs with calendar, email and chat. Its /update command fits this moment. Running /update does two things: it syncs tasks, and it refreshes Claude's memory from her current activity.

The plugin's other command, /memory-management, is the two-tier memory system that lets Claude save what it learns about how she works. Both come with the Productivity plugin, which may not be available yet in organizations where an admin manages plugins.